Last night a market researcher submitted a large group of survey-summary requests to Claude in one go. This morning he wants to know whether they are finished, whether checking repeatedly does any harm, and where the answers are.

His submission is a Message Batch, the Claude API's batch of Message creation requests. He retrieves it by placing its identifier in the path:

```
GET /v1/messages/batches/{message_batch_id}
```

This endpoint is idempotent, meaning that repeating the call has the same effect as making it once, so it can be used to poll for the batch's completion. Getting the answers takes a second step. The response contains a `results_url` field, and he makes a request to that URL to access the results of the Message Batch.